**Is Claude's browser toolset all or nothing? We've built most actions plus console reads, but a few mouse and key ones aren't done.**

You can shape it to what your executor implements. One `configs` object on the browser use tool entry can both add optional members and withhold default ones:

```json
{
  "type": "browser_toolset_20260801",
  "configs": {
    "read_console": { "enabled": true },
    "left_mouse_down": { "enabled": false },
    "left_mouse_up": { "enabled": false },
    "hold_key": { "enabled": false }
  }
}
```

The three disabled members vanish from the definition Claude receives, and unlisted members keep their defaults. Removal is no guarantee that a call naming a disabled member never arrives, so your executor still needs a path that answers such a call with an error result.